Running one organization inside an agency on Claude for Government means looking after its users, their roles and seat tiers, their usage, the billing, and the settings kept under Config. Organization owners do all of this in the organization admin portal. When the job spans several organizations across an agency rather than just one, tenant administration is the right starting point.